**Mapping out a Claude Managed Agents proof of concept**

*My manager wants a ticket breakdown for a Claude Managed Agents demo. How would you split the work?*

Five tickets cover a first app on Claude Managed Agents, which is in beta:

1. Install an Anthropic SDK for your language.
2. Define an agent, which holds the model, system prompt and tools.
3. Define an environment, which is the sandbox the agent runs in.
4. Create a session that references the agent and the environment by their IDs.
5. Open the session's event stream, send a message, and process events as they arrive.

Ticket 4 depends on the IDs from tickets 2 and 3, and ticket 5 depends on the session ID. In the Python SDK, the calls are `client.beta.agents.create`, `client.beta.environments.create`, `client.beta.sessions.create`, `client.beta.sessions.events.stream` and `client.beta.sessions.events.send`.